**I assumed skill-creator's `package_skill.py` just zips whatever folder I point it at, so I'd have to check the skill by hand beforehand. Is that right?**

No. According to the skill-creator guide in the plugin-dev plugin of Anthropic's `anthropics/claude-plugins-official` repository, `scripts/package_skill.py` validates the skill automatically before packaging anything. It checks four areas:

- the format of the YAML frontmatter (the metadata block at the top of SKILL.md) and its required fields
- skill naming conventions and directory structure
- the completeness and quality of the description
- file organization and resource references

The zip file is created only after the skill passes these checks.